# Code Review: Thinking Settings in a Move to Claude Sonnet 5.6

A pull request switches a Claude API service from Claude Sonnet 4.6 to `claude-sonnet-5-6`. It changes the model ID only. The request still sets `thinking.type` to "enabled" with a `budget_tokens` value, sets no effort level, and carries a comment asking whether a dated ID should be used for stability.

**Blocking: remove the manual thinking budget.** Setting `thinking.type` to "enabled" together with `budget_tokens` is extended thinking, the manual mode of earlier Claude models. It is deprecated on Claude Opus 4.6 and Claude Sonnet 4.6, and later models do not accept it. Claude Sonnet 5.6 is a later model, so these settings have to go.

**Context: what Claude Sonnet 5.6 uses.** With adaptive thinking, the model itself decides how much to think, and the effort parameter steers that decision. Adaptive thinking is always on for Claude Sonnet 5.6, as it is for Claude Opus 5.6 and Claude Fable 5.2. Claude Haiku 5.5 supports adaptive thinking but is not designated always on.

**Question: is `medium` effort intended?** Since the request leaves effort unset, the Claude API default applies. That default is `medium` for Claude Sonnet 5.6, Claude Opus 5.6 and Claude Haiku 5.5, and `high` for Claude Fable 5.2. Any other level must be set explicitly.

**Resolved: the ID is already pinned.** All Claude model IDs are pinned snapshots, and this covers the dateless IDs used from the 4.6 generation onward. An alias that points to a dated ID exists only for models before the 4.6 generation. `claude-sonnet-5-6` is its own snapshot, so the comment can be deleted.